Priya runs a small agency whose clients are plumbers, gyms and restaurants. Before adding anything new to her team's workflow, she wants to know how much of their routine work one Claude add-on would cover: tracking rankings across a neighborhood, watching rivals and keeping an eye on business profiles.

The Claude marketplace listing for Local Falcon states the plugin's scope. It says there are 37 tools spanning five areas: geo-grid rank tracking, competitor intelligence, campaign management, Google Business Profile monitoring, and AI search visibility tracking. The listing also claims that with these tools "Claude becomes a full-service local search and AI visibility analyst." That sentence is the listing's own characterization of the plugin. Priya can compare the five areas and the tool names at claude.com/marketplace/plugins/local-falcon against her team's task list.